A researcher who sorts a list of funders by award amount loses sight of the odds, and a sort by deadline buries the effort involved. When no ordering gives the whole picture, Claude in a Claude.ai chat can put odds, award, deadline and effort for all the funders into one chart. From there the researcher and Claude filter, try scenarios and prioritize together until a shortlist takes shape. Claude Academy presents this workflow under the title "Work through grant options in chat."